Application Default Credentials are the fallback for Claude Desktop on 3P with Google Cloud's Agent Platform (formerly Vertex AI). The fallback applies when none of these is set: `inferenceVertexCredentialsFile`, the OAuth client keys, the Workforce Identity keys, or `inferenceCredentialHelper`. The Google client library then follows the standard search path on the device, trying `~/.config/gcloud/application_default_credentials.json` first and the environment's metadata server after that.